**Self-test: outcomes in Claude Managed Agents (beta)**

An outcome is a task defined by a `user.define_outcome` event and graded against a rubric after every iteration. Try each question before reading the answer.

**Q1.** What does this Python SDK code print for a session whose outcome met its rubric?

```python
session = client.beta.sessions.retrieve(session.id)
for ev in session.outcome_evaluations:
    print(f"{ev.outcome_id}: {ev.result}")
```

*Answer.* It prints the outcome ID and result of each entry in `outcome_evaluations`, for example `outc_01a...: satisfied`. This is the polling way to check status.

**Q2.** The latest result is `needs_revision`. May the client send its next `user.define_outcome`?

*Answer.* Not yet. Only one outcome runs at a time, and chaining waits for a terminal `span.outcome_evaluation_end`. The four terminal results are `satisfied`, `max_iterations_reached`, `failed` and `interrupted`.

**Q3.** The first outcome ended as `failed`. Does the next outcome lose the earlier work's context?

*Answer.* No. `failed` is terminal, so chaining is permitted, and the session keeps its history from one outcome to the next.

**Q4.** An integration on a self-hosted sandbox expects its spreadsheet in `/mnt/session/outputs/`. What is wrong?

*Answer.* That path is where the agent writes deliverables, but self-hosted sandboxes are the exception and have no such directory.

**Q5.** A client sends `user.interrupt` in two sessions: one is mid-iteration and one is paused at its budget. How do they differ?

*Answer.* In the first, the outcome pauses with `result: "interrupted"` and the session becomes `idle`, open to a new outcome or a conversational turn. In the second, the interrupt is accepted but ignored, and the outcome is still active.